**Q: I wrote `types/index.d.ts` for my Claude Code mod's `$.state` values. Does `claude plugin validate` need anything else to check my code against it?**

Yes: the manifest needs the path. Add a `types` field to `.claude-plugin/plugin.json` that names the declaration file. For the `hello-tabs` mod, whose declarations are in `hello-tabs/types/index.d.ts`, the manifest looks like this:

```json
{
  "name": "hello-tabs",
  "version": "0.1.0",
  "description": "Opens a pane with two tabs and a counter",
  "author": { "name": "Your Name" },
  "types": "./types/index.d.ts"
}
```

With that field in place, `claude plugin validate` can compare the `$.state` values your module uses with the ones you declared.